A graduate student on a Pro plan had saved Claude Fable 5.1 as his model in Claude Code. One morning he notices his saved choice has changed, while his lab partner, who works under a Team plan, still has the old one.

This follows a change in Claude Code 2.1.321. Saved Fable 5.1 model picks move to `fable`, and the same release made Claude Fable 5.2 the default Fable model. The timing depends on the plan. On Pro and Max plans the move happens at once. On Team and Enterprise plans it happens once the organization allows it, which explains the difference between the two students.

To switch back to the earlier model, he runs:

```
/model claude-fable-5-1
```